**Which keys go with which gateway provider**

Routing a Claude apps gateway's inference to a provider means supplying the keys that fit that provider. The example configuration pairs them as follows:

- An API key in `auth.api_key` alone: `anthropic`.
- `region` and `auth: {}`: `bedrock`.
- `region`, a `models` list and `auth: {}`: `mantle`.
- `region`, `workspace_id` and `auth.api_key`: `anthropicAws`.
- `region`, `project_id` and `auth: {}`: `vertex`.
- `resource` and `auth: { use_azure_ad: true }`: `foundry`.

Each set forms one entry in the `upstreams` list of `gateway.yaml`.

```yaml
upstreams:
  - provider: vertex
    region: us-east5
    project_id: example-prod
    auth: {}
```